**Isn't an API key just an API key? A colleague mentioned an "Admin" one, and I assumed it was simply a stronger version of the key my app uses to send prompts.**

They serve separate purposes. Claude Platform has two kinds of API key. A Developer API key calls Claude, so it is the one your application needs for sending prompts through the Claude API. An Admin API key manages an organization. Choose by the job in front of you: if the code asks Claude for a response, create a Developer API key on the API keys page of the Claude Console, and if the code administers your organization, the Admin API key is the kind meant for that work.